**Q: Quick way to test that my Claude Code LSP plugin is working?**

Provoke an error on purpose. In a terminal session, ask Claude to introduce a type error in a file of the plugin's language and then fix it. With `pyright-lsp`, for example, use a Python file.

Look under the edit that introduced the error for a line of this form:

```
Found N new diagnostic issues in M files (ctrl+o to expand)
```

That line means the code intelligence plugin's language server started and is reporting problems to Claude. If the line never appears, run `/plugin` and check the **Errors** tab for a missing binary.